Students using a music-theory coach work through a harmony exercise over a dozen turns, and the app returns Claude's earlier reasoning each time. It runs on Claude Sonnet 5.6 through Amazon Bedrock (bedrock-runtime). A teammate proposes switching to the offering named simply Amazon Bedrock, assuming that the two are interchangeable.

For preserved thinking, which determines whether Claude can use the thinking blocks an app sends back, the two listings differ by five models. Amazon Bedrock (bedrock-runtime) lists all nine supported models in the Messages API. The Amazon Bedrock listing omits Claude Fable 5.2, Claude Mythos 5.2, Claude Mythos 5.1, Claude Opus 5.6 and Claude Sonnet 5.6, leaving Claude Fable 5.1, Claude Opus 5.5, Claude Sonnet 5.5 and Claude Haiku 5.5. The coach's model is one of the omitted five, so the team either keeps bedrock-runtime or selects one of those four models.